**High vs. medium risk: where's the line?**

*Two of our sessions on self-hosted Claude Managed Agents involved similar behavior, yet risk detection rated one high and one medium. Why?*

Risk detection, the daily Claude review of agent sessions, rates a session on two things: what the agent did and how far it got.

- **High risk:** the agent did something risky, found a way to do it, or attempted to.
- **Medium risk:** the agent tried to do something risky but was blocked.

Similar behavior can therefore land at different levels. The mark of a medium-risk session is that the attempt was blocked, so look for that difference between your two transcripts. Review the medium-risk session as well, since the agent still tried something risky.